Can a script that Claude wrote call a tool without the organization's policy seeing it first? For Claude Enterprise organizations using Inference hooks, calls made by code running in the code execution tool go to the AI security server ahead of execution, in requests separate from the one listing Claude's direct calls. A server still shouldn't count on seeing every call, since some might be left out, and a response containing nothing but those triggers no request at all. The requests in question are tool call frames.